**Should a hardening checklist enable HIPAA readiness on the staff organization?**

*Our standard practice for any new Claude organization is to enable every control on offer. I'm about to do that for the employee org, which is supposed to get Enterprise Frontier Safeguards next week. Any setting I should skip?*

Skip HIPAA readiness. An organization that has it on can't get Enterprise Frontier Safeguards (EFS, in beta), and the setting can't be turned off again, so enabling it would permanently rule out EFS for that organization. Leave it off in your internal organization, meaning the separate one for staff use of Claude. Also hold off on requesting zero data retention (ZDR) for that organization until it's linked to your customer-traffic organization, because the request can block the link.